**Blocking new API keys also blocks MCP tunnel tokens**

A Claude Enterprise organization that doesn't allow new API keys can't create connect tokens or setup tokens for MCP tunnels either, since one setting governs all of them. Previously issued tokens aren't cut off and last until their expiry. The Anthropic account team can explain how to permit new keys, and that conversation should happen while the current connect token is still valid. In claude.ai, Owners see this state as **Creating tunnel tokens is turned off for this organization**.